**How long does a Claude Managed Agents workload authorization grant live, and who controls the timestamps?**

At most 45 seconds from when it's issued. The grant is the JWT that Anthropic sends your OAuth token endpoint to identify an agent (beta, available by request), and Anthropic sets these four claims: `iat` is the issue time, `nbf` the not-before time, `exp` the expiry time, and `jti` a unique ID.

```json
{
  "iat": 1796745600,
  "nbf": 1796745585,
  "exp": 1796745645,
  "jti": "K7QZ3M2XVBN4WJ5RT6YHCD2PLE"
}
```

In this excerpt, `exp` falls 45 seconds after `iat`. The limit applies to the grant itself. The lifetime of the access token that you return is reported separately in `expires_in`.